**Context gathered once for the whole field**

Some questions apply to an entire treatment landscape rather than to any one competitor: how well the current standard of care (SOC) performs and what share of patients reach treatment goals, which needs remain unmet, which combinations are approved or in development, and what caused withdrawn or failed programs to stop. These questions are researched a single time, not repeated for each competitor, under the Research phase of asset-comps, a skill published in Anthropic's anthropics/life-sciences repository.